The cookbook-audit style guide in anthropics/claude-cookbooks prefers `dotenv` for handling the API key. Its setup template has the reader keep `ANTHROPIC_API_KEY=your_key_here` in a `.env` file, load it, and create the client with no arguments:

```python
import anthropic
from dotenv import load_dotenv

load_dotenv()

client = anthropic.Anthropic()
```

According to the guide, assigning the key to `os.environ["ANTHROPIC_API_KEY"]` in code teaches bad habits, and passing `api_key=os.getenv('ANTHROPIC_API_KEY')` to the client is redundant.